**Showing thinking text or text between tool calls with Claude Sonnet 5.6**

An application may show users what the model is thinking, or the text that appears between one tool call and the next. When such an application migrates its Messages API code to Claude Sonnet 5.6, the step to take is setting the thinking display. A related step has no condition attached. Because Claude Sonnet 5.6 can't have thinking disabled, response-handling code from every starting model must deal with thinking blocks.